**Customer use** doesn't require that end users talk to the model. In Anthropic's Verification Portal, it is the answer for an AWS account or a Google Cloud project behind a product or service that people outside your business use, including one where those people can't prompt the model at all. The alternative answer, **Internal use**, is for assistants, coding help, or data analysis that serve you or your team. Only Anthropic support can change your answer afterward.